After Claude completes a delegated task, the result is a file that can be previewed in the app, and the same file sits in the user's folder, ready to open there. It ends up there because Claude changes files on the user's computer as it works. This is why, in Claude Cowork, the thing to review at the end is the artifact and not the chat conversation.